Workspaces, the Anthropic API Console feature for managing multiple Claude deployments, became available to all Anthropic API users in the Console at launch on September 10, 2024. Getting started involves creating a Workspace with a workspace-scoped API key. For developers who wanted to learn more, Anthropic pointed to the detailed guides in its Help Center.